**Q: I installed the Zoom plugin for Claude and I'm looking for a list of every Zoom Scheduler endpoint. Is there one I can trust, or is it somebody's hand-picked summary?**

There is one. The Zoom plugin, a partner-built Claude plugin in the GitHub repository anthropics/knowledge-work-plugins, has a rest-api skill that includes the file `references/scheduler.md`. That file describes itself as the authoritative endpoint inventory for the Zoom Scheduler API. By its own account it is not a hand-picked selection: it says it mirrors the official Zoom API Hub OpenAPI document for the Scheduler product area, and that its HTTP methods and paths are generated from the `paths` object of that OpenAPI document. The full location in the repository is `partner-built/zoom-plugin/skills/rest-api/references/scheduler.md`.